**Q: On past projects we've locked our Electron version alongside our SDK version and written down which pairs work. My guess is that the Zoom plugin recommends the same for the Zoom Meeting SDK. Right?**

Yes, that matches the first two steps of its control strategy. The Version Drift troubleshooting page in the Electron Meeting SDK skill of the partner-built Zoom plugin, in the anthropics/knowledge-work-plugins repository, tells you first to "Pin tested Electron + SDK versions", so the Electron runtime and the Zoom Meeting SDK both stay at versions you have tested. Its second step is to keep a compatibility matrix, a record of which versions go together, in your own project's docs. The page gives this advice because Zoom Meeting SDK integrations on Electron are sensitive to dependency drift.